Week-over-week comparison needs history, and in Claude for Manufacturing's overnight report that history comes from stored day records, one for each production day. Without any such records, the comparison is to be skipped and the dashboard's trend panel states that no history exists yet. Claude gets this instruction from the `morning-plant-pulse` skill, which keeps one Operations Command Center dashboard per site with 14 and 30 day trends.